Reva.ai is one of the listed Claude Compliance API integrations, and it brings runtime authorization to Claude Code and Claude Enterprise agents. Reva evaluates policy at the moment an agent acts, using pre-tool hooks and Inference Hooks. Each request is checked against the agent's purpose and its normal patterns, which lets Reva catch drift and misuse that permission checks alone miss.